Suppose a streaming Claude API request defines a tool that accepts a block of code, and the developer wants that input without server-side buffering. Streaming is already enabled, so one requirement is met. What remains is to mark that user-defined tool, and any other that needs the same treatment, with `eager_input_streaming: true`. Together these two settings give fine-grained tool streaming. Since the server does not check such input as JSON before sending it, incomplete or malformed JSON can reach the application.